Refusals for safety reasons don't surface as HTTP errors in Claude structured outputs, the feature that constrains output to a JSON schema. The response carries status 200 and `stop_reason: "refusal"`, and you are billed for the tokens generated. Because the refusal message takes precedence over schema constraints, the output might not match your schema. A Python check on the result of `client.messages.create`:

```python
if response.stop_reason == "refusal":
    print("Request refused; output might not match the schema")
```